The `explanation` field in a Claude content moderation response is the part of the JSON reply where Claude states why a message was flagged. Removing it from the requested response format reduces output tokens further. Anthropic mentions this option alongside its moderation cost estimates for Claude Haiku 5.5, Claude Opus 5 and Claude Opus 4.8. Those estimates are based on Anthropic's example batch processing prompt, and actual costs might differ from them.